Two questions come up when moving MCP (Model Context Protocol) servers from Claude Desktop into Claude Code on macOS or WSL, the two platforms where the import runs: where the servers get saved, and whether the import worked. To have them saved in your user configuration, append `--scope user` to the import command. To verify the result afterward, list the configured servers.

```bash
# Import into the user configuration
claude mcp add-from-claude-desktop --scope user

# Verify the import
claude mcp list
```